**Q: I've done config reviews by hand for years and usually start from the options. Where does the Claude Security plugin start when it hunts for settings that switch off a check together?**

A: It starts at the check. The plugin's configuration interaction audit, stage 3 of the attack-surface-analysis skill for Claude Code, works backward from each enforcement point, the code location where a security check executes. It extracts the condition under which enforcement runs, after applying the resolution order (such as precedence across sources and last-write-wins rules) and normalization writes, where one option's value rewrites another's.

The condition is expressed over operator-set option values, because the operator sets the pre-normalization values and reasons about those.